Does a Claude Enterprise (claude.ai) organization send administrative requests to a different address than a Claude Console (Claude Platform) organization? It does not. What differs is the Admin API key each type authenticates with and the subset of endpoints each type may call: workspaces are Console-only, for instance, and spend limits are Enterprise-only. The address stays constant because the Admin API is a single set of endpoints rooted at `https://api.anthropic.com/v1/organizations/`.